# Worked example: filling out an order form with the PDF Skill

Agent Skills are directories of instructions that Claude reads with bash as a task unfolds. This trace follows an agent equipped with several Skills, one of them named `pdf`.

The user attaches `/mnt/uploads/order_form.pdf` and writes, "Fill out this PDF based on what you know about me."

**First call.** Claude chooses to trigger the PDF Skill, and it does so by reading the main instruction file:

```bash
cat /mnt/skills/pdf/SKILL.md
```

The file's contents come back as the tool result. From that point the instructions are in the context window and guide the work.

**Second call.** The instructions refer to a separate file about forms. Because the user asked for form filling, Claude follows the reference:

```bash
cat /mnt/skills/pdf/forms.md
```

Compare a different request. Given a custom `pdf-processing` Skill and a request to extract and summarize a PDF's text, Claude reads `pdf-processing/SKILL.md` and never opens that Skill's `FORMS.md`, since no form has to be filled. The task decides which referenced files get read.

**Doing PDF work yourself.** On the Claude API, the pre-built PDF Skill has the `skill_id` value `pdf`; the other pre-built IDs are `pptx`, `xlsx` and `docx`. On claude.ai, which supports both pre-built and custom Skills, the pre-built ones need no setup and are active when you create documents.